**Q: I assumed one Claude Meetings toggle covered connector use during meetings, spoken requests included. So there's a single update type to match in the Compliance API feed, right?**

No, the Claude Compliance API reports two separate settings, each with its own `type` in the `updates` array of a `ClaudeOrganizationSettingsUpdated` activity from `GET /v1/compliance/activities`.

- `claude_meetings_member_connectors_enabled` records a change to the setting that lets Claude use a member's connectors when that member asks during a meeting.
- `claude_meetings_voice_requests_enabled` records a change to the setting that lets members ask Claude out loud, in meetings, for what needs their connectors.

Match on both if you want to follow both settings. In each object, `previous_value` (before the change) and `current_value` (after it) are optional booleans that can also be null.